**Q: How do I check how many input tokens a request uses, tool definitions included?**

The Anthropic Python SDK has `client.messages.count_tokens`. Give it the `model` and `messages`, and add `tools=tools` when you want tool definitions included. Read the number from `input_tokens` on the response. This helper handles both cases for Claude Sonnet 5.5:

```python
import anthropic

client = anthropic.Anthropic()
MODEL_NAME = "claude-sonnet-5-5"

def count_tokens(messages, tools=None):
    if tools:
        response = client.messages.count_tokens(model=MODEL_NAME, messages=messages, tools=tools)
    else:
        response = client.messages.count_tokens(model=MODEL_NAME, messages=messages)
    return response.input_tokens
```

The `tools` argument is optional, so omit it when you only have a message list to count.